**Q: After our compromise I deleted `data/` but kept the Docker Compose directory and `.env`. Should I rerun the normal directory preparation commands for the new Claude Enterprise MCP tunnel?**

No. When you reuse the directory, one command takes their place. Run it in your deployment directory:

```bash
sudo install -d -m 0700 -o 65532 -g 65532 data
```

The `.env` file also needs two edits, made after the Owner creates the new tunnel and before you install. Change `TUNNEL_ID` to the new tunnel's ID and `TUNNEL_DOMAIN` to its domain.

One exception applies. If the old tunnel's banner said "This is a beta tunnel," use a new directory, because the old `.env` can hold the old token or key.